An archivist let a Claude-built desktop tool reorganize her scan folders. The job is finished, and she no longer wants it able to change her files.

For artifacts installed as apps (a Claude Desktop beta feature), she takes the permission back under "Permissions." On macOS, with the app open, she clicks its name in the menu bar. On Windows, she right-clicks the title bar or presses Alt+Space. In Claude Desktop, she goes to File > Apps and selects the app while it's open. "Report Artifact" is in the same menu, if it's available.

Turning off full access, the permission to run programs and read, change, or delete files, can reload or close the app, so she should save first. It stops the programs the app started, except any that separated themselves from the app. It doesn't undo changes already made, so her folders stay reorganized.